**Adding the `imap_uid` column by hand**

To give the `emails` table of the email-agent demo its `imap_uid` column manually, with no Bun or TypeScript script involved, one shell command is enough. The demo is part of the anthropics/claude-agent-sdk-demos repository, and the column holds UIDs from the IMAP mail server. Redirect the migration file into the database using the SQLite CLI:

```bash
sqlite3 database/emails.db < database/migrations/add-imap-uid.sql
```

Emails already in the database have `NULL` in the new column afterward.